# Decision guide: what can a team reuse from the MCP Registry?

A team that wants a private catalog of Model Context Protocol (MCP) servers often looks first at the official MCP Registry, the open catalog and API for publicly available servers. Some parts of it apply to a private catalog and others do not.

**The team wants its catalog to expose metadata in a standard way.** The Registry API Specification fits this need. It is an OpenAPI spec, and it defines how any registry, whether official or private, exposes MCP server metadata.

**The team wants to deploy the official registry's code on its own infrastructure.** The codebase in the modelcontextprotocol/registry repository is a poor fit. It supports only the official hosted instance and is not intended for external deployments. The MCP Registry Working Group, which maintains it, has made no commitment to deliver an enterprise-ready or reusable registry implementation.

**The team wants a place to store and serve server binaries.** The official registry does not fill that role. It catalogs metadata and is not a package registry, so hosting, distributing, and executing server code or binaries all fall outside its scope.

**The team wants a library for calling the registry API.** Client SDKs, meaning generated or hand-maintained libraries that help clients and sub-registries (which further distribute server metadata) integrate with the API, are within the Working Group's scope. In the group's charter as last updated on 2026-07-30, however, client SDK generation and publication was still at the Ideating stage, with a target of Q3 2026.